A template at a dental-clinic software company stamps out Go declarations for Claude's Anthropic-defined tools, and every line it emits ends in `{}`. The developer maintaining it now adds tool search and wants to know if the same template applies.

It does not. In the Anthropic Go SDK, `ToolSearchToolRegex20251119Param` and `ToolSearchToolBm25_20251119Param` are the only Anthropic-defined tool params that an empty literal leaves incomplete. The other params hold `Name` and `Type` as `constant.*` types, whose zero value marshals correctly. The two tool-search params hold `Type` as a string enum, and the developer has to set it. The template needs a special case for each:

```go
regex := anthropic.ToolSearchToolRegex20251119Param{
    Type: anthropic.ToolSearchToolRegex20251119TypeToolSearchToolRegex20251119,
}
bm25 := anthropic.ToolSearchToolBm25_20251119Param{
    Type: anthropic.ToolSearchToolBm25_20251119TypeToolSearchToolBm25_20251119,
}
```

Each one then goes into a `ToolUnionParam` through its matching `Of*` field.